# How to add text to Claude's context from a Claude Code hook

Claude Code hooks are shell commands tied to lifecycle events. Claude Code sends each hook a JSON object on stdin, and the hook replies through stdout, stderr and its exit code. Two of those replies can put text in front of Claude.

**1. Choose the event and see what it provides.** All events pass common fields such as `session_id` (the session's unique ID) and `cwd` (the working directory when the event fired). `UserPromptSubmit` adds the `prompt` text. `SessionStart` adds `source`, which tells the script whether the cause was `startup`, `resume`, `clear`, `compact` or `fork`.

**2. For the simple route, print plain text and exit 0.** On `UserPromptSubmit`, `UserPromptExpansion`, `SessionStart` and `PostModelSwitch`, stdout that Claude Code treats as plain text is added to Claude's context. This `SessionStart` script prints a reminder only after compaction:

```bash
#!/bin/bash
SOURCE=$(jq -r '.source')
if [ "$SOURCE" = "compact" ]; then
  echo "Deploy freeze until Friday."
fi
exit 0
```

**3. For structured output on `UserPromptSubmit`, print JSON and exit 0.** The text goes in `hookSpecificOutput.additionalContext`. The following output attaches the branch state to every prompt:

```json
{
  "hookSpecificOutput": {
    "hookEventName": "UserPromptSubmit",
    "additionalContext": "Current branch: release-42. Deploy freeze until Friday."
  }
}
```

**4. Check the nesting.** An `additionalContext` key placed at the top level, outside `hookSpecificOutput`, is silently ignored by Claude Code.